Depth `10`, concurrency `10`, Android excluded: these were the settings of a documentation crawl run against `https://developers.zoom.us/docs/phone/`, the Zoom developer pages for Zoom Phone. The crawled pages served as the basis for the Zoom Phone skill, which ships inside the partner-built Zoom plugin for Claude in the anthropics/knowledge-work-plugins repository on GitHub. The settings are written down in that skill's file `references/source-map.md`.